# Decision guide: handling each field returned by `exchangeRequiredFields`

When an exchange is connected to Tres Finance through the tres-wallets-upload skill (TRES Finance plugin for Claude Code), the TRES MCP query `exchangeRequiredFields` returns the fields for that exchange. Each one has a `name`, `type`, `description` and `mapping`. The skill's rules for Claude can be applied field by field as a series of questions.

**Does `mapping` start with `https://`?** If it does, the field is a link to an integration guide and not a credential. It should appear as a clickable link, with no value requested. Otherwise the field is stored as an input.

**What wording does the user see?** The label comes from `description`, which is human-readable. The `name` property is the credential field key.

**What kind of input is it?** The `type` property decides that.

**Does `name` contain "secret", "private", "signing" or "passphrase"?** In that case the user is told the value will be stored securely.

**Is the field optional?** Then it is clearly labelled `(optional)`. An OKX sub-account is the skill's example.

**Where does the value go?** The `mapping` property, for example `platform_keys.api_key`, is the key used to construct `platformKeys`. That variable carries the credentials in the `updateBatchInternalAccounts` mutation, which creates the account. It has to be a JSON string built from the collected mapping and value pairs, not an object:

```json
{
  "platformKeys": "{\"api_key\": \"...\", \"api_secret\": \"...\"}"
}
```